While recording a training video, a sales trainer flubbed an explanation and said it again. He also opened with a long greeting and wandered into an anecdote about parking. He remembers his words but has no idea of the timestamps. The Descript plugin for Claude supports editing video by transcript, meaning that cuts are identified through the written record of the speech. He can ask Claude to cut a section by what was said, which handles the parking story. He can ask it to trim an intro, which handles the greeting, and to remove a retake, which handles the repeated explanation. Underlord, Descript's AI editor, makes each of these edits in a Descript project.